A private practice serving several clients needs the context of one client or matter kept apart from the others. Anthropic's claude-for-legal Product Counsel Plugin handles this with separate workspaces that prevent context from leaking between clients and matters, a feature intended only for multi-client private practice. The options new, list, switch, close and none belong to the command that manages those workspaces:

```
/product-legal:matter-workspace
```